**Coming from chat-style APIs: what goes in the payload for a user turn on an agent session?** *I expected a top-level text field.*

Claude Managed Agents (beta) sessions take events. The SendEvents request body is an object with an `events` array, and every item in that array declares its `type`. A user turn is a `user.message` event, whose text goes in a `content` array of blocks:

```json
{
  "events": [
    {
      "type": "user.message",
      "content": [{ "type": "text", "text": "List the failing tests." }]
    }
  ]
}
```

Note that `type` appears at two levels: once for the event and once for each content block. The SDK method is `client.beta.sessions.events.send` in Python and TypeScript, and `client.Beta.Sessions.Events.Send` in Go.